An Owner of the Claude organization is needed for three tasks when an administrator sets up Cowork (local mode), meaning local Cowork sessions in Claude Desktop, for a HIPAA-ready Claude Enterprise organization:

* Providing the organization ID for the Claude Desktop policy, the settings that a device management tool installs on each computer
* The network setting for Cowork, which limits network access for Cowork shell commands
* Checking that Cowork is on after the HIPAA configuration is applied

Arrange these requests early.